**Worked example: filling a family-by-version grid for a Claude evaluation**

A researcher at an organization that is not verified wants to compare Claude API models version by version. She draws a grid for versions 5, 5.1 and 5.2 and enters only IDs that are current.

| Family | 5 | 5.1 | 5.2 |
|---|---|---|---|
| Fable | `claude-fable-5` | `claude-fable-5-1` | `claude-fable-5-2` |
| Mythos | `claude-mythos-5` | `claude-mythos-5-1` | `claude-mythos-5-2` |
| Opus | `claude-opus-5` | none | none |
| Sonnet | `claude-sonnet-5` | none | none |
| Haiku | none | none | none |

**Reading the columns.** Plain version 5 appears in four families, each model Active with a 1M-token context window and 128K max output. Versions 5.1 and 5.2 appear in Fable and Mythos only, and those four models have the same 1M and 128K limits.

**Striking a row.** The three Mythos models are Active for verified organizations only, so that row is unavailable to her. Five of the eight filled cells remain.

**Handling Haiku.** The empty row does not mean the family is missing. No plain version 5 Haiku is current, and the 5-series entry is Claude Haiku 5.5 (`claude-haiku-5-5`), with 1M context and 128K max output. The second current, Active Haiku is Claude Haiku 4.5 (`claude-haiku-4-5`), with 200K context and 64K max output, the only one of the pair with a dated full ID, `claude-haiku-4-5-20251001`. Test cases shared with Claude Haiku 4.5 have to fit those smaller limits.

**Widening the study.** Dropping the version restriction gives her 15 of the 18 current models: three Fable, six Opus, four Sonnet and two Haiku.